On rollout day at an engineering consultancy, a surveyor authorizes Claude in the browser, returns to Excel, and reads "Claude isn't available for your organization here". Grace, the organization's Owner, gets the screenshot.

In the Claude for Microsoft 365 add-in, this message means the member can't use add-in sign-in in the organization that they chose. Grace makes three checks, starting in the Enterprise Admin Console:

1. The Connection page under Desktop 3P is saved.
2. "Allow sign-in from the Claude add-in" is on under Office Agents. Sign-in from the add-in is off by default, and members also see this message after an admin turns it off.
3. The surveyor is still a member of the organization.

After correcting whichever check fails, Grace asks the surveyor to select "Try again" or to sign in again.